# Design note: logging the result of a federation issuer archive job

**Context.** An internal job archives unused federation issuers, the external OIDC identity providers registered for workload identity federation on the Claude API. It calls the beta endpoint `POST /v1/organizations/federation_issuers/{federation_issuer_id}/archive` with an `org:admin` OAuth access token, because the endpoint does not accept Admin API keys.

**Decision 1: retry by resending.** The operation is idempotent. When an issuer has been archived before, another call returns that issuer with the `archived_at` it was originally given. The job therefore needs no lookup before a retry.

**Decision 2: take the archive time from the response.** Since a repeated call preserves the first timestamp, the job's own clock could be wrong about when the archive took place. The log records `archived_at` and `archived_by_actor_id` as returned.

**Decision 3: parse the whole 200 body.** The parser expects `type` to be `"federation_issuer"` and handles these members:

- Identity: `id`, `name`, `issuer_url`
- History: `created_at`, `created_by_actor_id`, `updated_at`, `updated_by_actor_id`, `archived_at`, `archived_by_actor_id`
- Other top-level values: `check_jti`, `max_jwt_lifetime_seconds`, `jwks_polling_disabled_at`
- Nested objects: `jwks`, `poll_status`

**Decision 4: store the nested objects intact.** A sample issuer named `github-actions` returns a `jwks` object whose `type` is `"discovery"`, accompanied by `ca_cert_pem` and `discovery_base`. Its `poll_status` object has three members, `consecutive_failures`, `last_fetched_at` and `next_poll_at`. The job writes both objects to the log unchanged.

**Limit.** Resending does not get past the HTTP 400 returned while a live (non-archived) federation rule references the issuer. The job reports that case to an administrator.